A planning ticket for a comic-book translation tool says "slow everywhere, probably the prompt." Nobody has timed anything, yet someone has pencilled a number of seconds beside each idea for fixing the Claude API calls.

A useful latency profile is more exact about the cause and more careful about the numbers. It names the largest term of the latency equation, meaning the biggest contributor to the wait per task, and gives the evidence for it, whether from timing logs, the code or a timed run. Seconds appear in the report only when they come from real timing. Each untimed idea is sized as largest, medium or small, so that a reader cannot take a guess for a measurement. For this tool, the pencilled figures come out, and an entry might read: "Shorter output shape: largest, because the code asks for long commentary on every panel; not yet timed."